Suppose a multiagent Claude Managed Agents session has one thread stopped at the session budget cap (`budget_reached`) while a second thread waits for an answer to a tool ask. The waiting thread can still be answered normally, because events that settle work in progress, such as `user.tool_result`, pass through at the cap. The pending ask takes priority in reporting, so the session-level value is `requires_action`.